For a Claude Code plugin with several Model Context Protocol (MCP) servers, or one whose author wants concerns separated and maintenance easier, the plugin-dev mcp-integration skill recommends a dedicated file at the plugin root named `.mcp.json`. A simple plugin with only one server can instead keep everything in one configuration file. That second option places the server definition inline in `plugin.json`, under a field called `mcpServers`.